**Q: I think Reply.io MCP for Claude has a bulk-approve tool as well as a single-message one. Is that so, and what handles playbooks and offers?**

Yes, both exist. The tool list for Reply.io MCP for Claude, the plugin that links a Reply.io account to Claude, includes `reply_approve_message` and `reply_bulk_approve_messages` for approving messages. For knowledge bases, it lists `reply_add_knowledge_base_source` and `reply_attach_knowledge_base_to_sequence`. Offers are covered by `reply_attach_offer_to_sequence`, and playbooks by `reply_attach_playbook_to_sequence`. As their names indicate, the three attach tools each link a knowledge base, an offer or a playbook to a sequence.